**Q: I sent `"workflows": null` to switch workflows off for my Claude Managed Agents agent. Why are they still enabled?**

Null doesn't mean off. In a `multiagent_20261001` configuration (the `multiagent` parameter of Claude Managed Agents, in beta under `anthropic-beta: managed-agents-2026-04-01`), a key sent as null takes its default value, whether you are creating the agent or updating it. The default for `workflows`, which lets the agent start workflow runs, is enabled, so null turns them on. Disable them explicitly:

```json
"multiagent": {
  "type": "multiagent_20261001",
  "workflows": {"type": "disabled"}
}
```

The same rule means `"subagents": null` enables subagents and `"advisor": null` leaves the agent with no advisor, since those are their defaults.